**Q: My handler grabs the first tool call from each response, because Claude only calls one tool per turn, right?**

That assumption is wrong for Claude Sonnet 5.5 with adaptive thinking (`thinking={"type": "adaptive"}`), which can request several independent tools in parallel in one response. In a Claude Cookbook example, a user asked about moving a London tech meetup indoors and what to open the talk with. Claude Sonnet 5.5 reasoned that London weather and outdoor tech news were unrelated requests, so it could fetch both at once. Its response contained two `tool_use` blocks, one for `weather` and one for `news`. Your loop must execute every `tool_use` block in the turn. With the Anthropic Python SDK, collect them all first:

```python
tool_use_blocks = [block for block in response.content if block.type == "tool_use"]
```

Return all of their results together in a single user turn.